**Q: Someone on my team claims the engineers at Cognition stopped typing code themselves. That sounds exaggerated. Did the company really say it?**

Yes, its CEO did. Scott Wu of Cognition, the maker of the AI software engineer Devin, said in a Q&A with Anthropic: "Right now, our engineers at Cognition don't type code anymore." He explained that an engineer could give instructions and prompts to agents and have the agents go do the work. The statement describes Cognition at the time of that interview and comes from Wu himself. He paired it with a prediction about the wider practice: although he said he loves typing code, he doesn't think it is something people will need to do "for all that much longer."